`--exec-path <path>` is a flag of the Claude Code self-hosted runner, the process that executes Claude Code cloud sessions on your own hosts. It names the binary or wrapper script that the runner spawns for each session. Left unset, the runner spawns its own binary. The paired environment variable is `SELF_HOSTED_RUNNER_EXEC_PATH`, and the flag takes precedence when both are set. Self-hosted environments are in public beta on Team and Enterprise plans.

```bash
claude self-hosted-runner --environment-secret-file /etc/runner/secret \
  --exec-path /opt/runner/wrapper.sh
```